A software developer is thinking of leaving a retail company for nonprofit work but doubts that a hunger-relief charity would have a real engineering team or use current AI tools. Mid-Ohio Food Collective, Ohio's largest food bank, is a case worth checking. Anthropic's customer case study says it runs one of the largest software and data teams in the charitable food system, which it needs in order to keep pace with FreshTrak, its platform used at some 2,500 sites. The team builds with four Anthropic products. Claude Code is used for deeper engineering such as larger refactors and migrations. Claude Tag takes briefs from engineers in Slack and opens pull requests. Claude Design supports the interface and design system. The Claude Developer Platform underlies a recurring research environment for leadership.